**Decision guide: automatic or reviewed memory updates with dreaming in Claude Managed Agents**

Dreaming is a memory feature of Claude Managed Agents. It goes over an agent's earlier sessions together with the agent's memory store, where its saved memory lives, finds patterns, and produces a reorganized version of that memory. A developer adopting it faces one prerequisite and one choice.

**Prerequisite: access.** As of its May 6, 2026 changelog entry, dreaming is a research preview. It sits behind the beta header `dreaming-2026-04-21`, and developers need to request access before they can use it.

**What changes in memory.** The reorganized memory differs from the original: entries that duplicate each other are merged, and entries that have become stale are replaced. The choice below decides whether a developer looks at those changes first.

**The choice: how much control to keep.** Anthropic leaves this to the developer and offers two options.

- *Let dreaming update memory on its own.* The merges and replacements take effect without a review step. This suits a developer who is content for the memory to be reorganized without inspecting each change.
- *Review the changes before they are applied.* The developer sees what dreaming proposes first. This suits a developer who wants to check, for example, which entries were treated as duplicates or as stale before the memory is altered.

Under either option, the underlying work is the same review of past sessions and saved memory. The difference lies in whether the developer examines the result before it reaches the agent's memory.